`claude_insights_report_template_created` is an activity type in the Claude Compliance API feed, available through `GET /v1/compliance/activities`. It records that an organization admin saved a new Smart Reports template, which is something that reports can be started from. Smart Reports are aggregate analyses of the organization's usage over a date range. The activity names the new template in its required `template_id` field, with a value such as "itpl_01HX...".